**A number appears where the project ID was expected**

A developer of a podcast transcription service has just linked a Google Cloud project to her Anthropic organization. She typed in the project ID and verification succeeded, yet that ID isn't how the project shows up in her linked accounts. She sees a number and worries that she connected somebody else's project.

The number is expected. Anthropic's Verification Portal lists a linked Google Cloud project by its project number, not by the project ID that you entered. The two identifiers appear at different moments: when you click **Link account** and select Google Cloud, you enter the project ID, not the project number. After linking, the portal shows the number.

To recognize her project in the portal, she looks for its project number. The account's page shows the status **Linked** when the link succeeded.